A financial researcher's chart-reading script works for the first few close-ups that Claude requests, and then its requests grow too large for the API. Each close-up is a large PNG, chosen because the source chart was a PNG.

Every tool result stays in the conversation, so the images accumulate. A few PNG crops of a detailed chart, each magnified to fill the model's full image budget, can exceed the Claude API's 32 MB request size limit. The Claude Cookbook's Python zoom tool therefore returns zoomed crops as JPEG rather than PNG, which keeps each zoom to a fraction of that size:

```python
{
    "type": "image",
    "source": {
        "type": "base64",
        "media_type": "image/jpeg",
        "data": pil_to_base64(zoomed, "JPEG"),
    },
}
```

Here `zoomed` is the magnified Pillow crop and `pil_to_base64()` is the recipe's encoder. For conversations that accumulate many large images, the Files API keeps request payloads small regardless of history length.